# What a Managed Agents sandbox pod gets by default

Claude Managed Agents can run its self-hosted sandboxes on a Kubernetes cluster, one gVisor pod per session, installed with the Helm chart `cma-sandboxes`. The Agent Sandbox controller manages the pods, and a component called the dispatcher runs beside them in the same namespace.

**Start-up.** With the upstream Agent Sandbox controller, a warm pool holds 2 pods ready in advance, a number set by `sandbox.warmPoolSize`. The GKE add-on works differently: its pool is empty, and a session's sandbox is created when the first work item for that session arrives. On a GKE Sandbox node that had already pulled the image, the step from creation to a running pod took about eight seconds.

**Storage and compute.** Unless the settings file changes them, each sandbox has:

| Resource | Default | Setting |
|---|---|---|
| `/workspace` volume, `ReadWriteOnce` | 10 GiB | `sandbox.workspace.size` |
| `/tmp` scratch space | 2 GiB | |
| `/mnt/memory`, for the session's memory stores | 2 GiB | |
| Requests | 0.5 CPU, 1 GiB | `sandbox.resources` |
| Limits | 2 CPU, 4 GiB | `sandbox.resources` |

**Going idle.** Thirty minutes after a session goes idle, the sandbox's worker stops (`sandbox.idleTimeout`). This suspend leaves the `/workspace` volume in place, because the volume is removed only together with the sandbox. A suspended sandbox keeps its disk until one of two things happens: the session ends, or the dispatcher deletes the sandbox after `dispatcher.retentionDays` idle days. That setting defaults to 0, which turns the deletion off, so under default settings a session that is idle but not ended goes on holding its volume.